Hannah manages a small online shop and wants help editing her site's code. She has spent an afternoon pasting install commands into a black window and reading errors she doesn't understand, and she would rather click through something.

The Claude Code Desktop app fits her situation. It lets a person install and use Claude Code through a graphical interface and skip the terminal entirely. On macOS or Windows, she downloads the app for her platform and starts coding without any command-line setup. Hannah has a Windows laptop, so she picks the Windows download.

Linux works differently. Her nephew, who helps with the shop from a Linux machine, installs the Claude Code Desktop app with apt, the package manager, by following the Linux install instructions.